NetworkPolicy is the Kubernetes resource that the Helm chart for a Claude Enterprise MCP tunnel uses to block all ingress to the tunnel stack's pods. The block works only when the cluster's network plugin enforces the policy, so confirm that yours does. This check matters because the stack's proxy, `mcp-proxy`, doesn't authenticate its caller. A process that gets through to the proxy also gets through to the MCP servers behind it.